# Decision guide: how much approval for MCP skills in Claude Code

An MCP skill is a skill supplied by an MCP server (Claude Code v2.1.331 or later, v2.1.347 or later for claude.ai connectors). Whether Claude Code prompts you when Claude tries to load one depends on the permission mode and on your rules.

**You want to see a prompt when Claude loads a skill.** Work in Manual or `acceptEdits` mode, both of which show one.

**You want fewer interruptions.** In auto mode, a classifier takes the place of most prompts. It makes its decision without reading the skill.

**You accept the skill as it is now.** In the terminal, choose **Allow this version** if the prompt shows it. The prompt and the classifier are then both skipped until the skill's files change. Deleting the rule in `/permissions` withdraws the approval.

**You want to approve every load.** Use an ask rule or the **Restrict to Always ask** option. Claude then needs your approval each time, and this holds in auto, plan, and `bypassPermissions` modes as well. For a server named `docs`, this rule goes in `ask`:

```text
Skill(mcp__docs__*)
```

**You work in plan mode.** With no ask rule and no **Restrict to Always ask** option, plan mode prompts you even for versions you allowed earlier. The exception is a terminal session with bypass available, where the skill can load with no prompt.

## A limit on all of these choices

The approvals above cover Claude loading a skill. If you type the skill's command at the prompt yourself, or send it over Remote Control, the skill can load without approval.